**After grow-pipeline finishes, how do I find out what it did and what's left for me?**

Read the recap at the end. A run of the grow-pipeline skill in Anthropic's small-business plugin closes with a one-paragraph summary covering five things. It reports what the market read said, then how many prospects made the list and how that list was built. It states how many messages were drafted versus sent, and to whom. It records what was written to the CRM. Finally, it says what still needs the owner, so any pending decisions are in the same paragraph as the results.